**Review briefing: two authentication checks for a Node.js Zoom backend**

A reviewer examining a Zoom integration can compare it against the authentication guide in the partner-built Zoom plugin, which is published in Anthropic's knowledge-work-plugins GitHub repository. Two areas are covered below: incoming webhook requests and the tokens used for outgoing API calls.

**Incoming webhooks.** The guide's example defines `verifyWebhook(req, secret)`, a function that reports whether a request's signature matches the one computed locally. The hashing uses Node's `crypto` module, where `message` is the string built from the request's timestamp header and body:

```javascript
const signature = crypto
  .createHmac('sha256', secret)
  .update(message)
  .digest('hex');
```

In the sample `POST /webhooks/zoom` route, the secret is supplied through the environment variable `ZOOM_WEBHOOK_SECRET`. When verification fails, the route stops there and never processes the event body:

```javascript
if (!verifyWebhook(req, process.env.ZOOM_WEBHOOK_SECRET)) {
  return res.status(401).send('Invalid signature');
}
```

A reviewer would look for that early HTTP 401 ahead of any event handling.

**Outgoing API tokens.** The guide marks Zoom JWT apps as deprecated and says to migrate them to Server-to-Server OAuth, its recommended method for backends. A line like `const token = jwt.sign(payload, apiSecret);` is the old pattern. The guide's replacement is `const token = await getServerToServerToken();`, which obtains a Server-to-Server OAuth token instead of signing one.

Where the old line still exists, the reviewer can measure progress against the guide's sequence. A new Server-to-Server OAuth app is created first, and it requests the same scopes, meaning the same permissions. The code is then switched to the OAuth token endpoint and tested thoroughly. Deleting the JWT app is the fifth and last step.